Both `ccr_agent_proxy_rule_created` and `ccr_agent_proxy_rule_updated` describe a Claude Tag domain entry in the state that a change left it in. To find what changed, compare the Activity Feed event with the previous event that has the same `rule_id`. That comparison has a blind spot: an edit to the text of a path pattern or path prefix doesn't show in it. The Claude Tag API, one of the two places where these changes can be made alongside claude.ai, is in beta for Claude Enterprise organizations only.